**Who holds the bucket, and what follows from it**

Under Enterprise Frontier Safeguards (EFS), a company that gets EFS through a platform may hold its own storage bucket, or the platform may hold it. That choice decides who reviews the customer's Safety Cases, the EFS records that list messages for review.

If the platform holds the bucket, its team does the review. Its poll for Safety Cases can be limited to one customer by passing that customer's user profile ID in the `user_profile_id` query parameter, which is `userProfileId` in Java, `userProfileID` in PHP and `UserProfileID` in C# and Go. The narrowed list is not guaranteed complete. Listing without the parameter and comparing `transcripts[].user_profile_id` reveals any case it skipped. A single case can also mix tenants: although it names one customer's profile, messages from other customers may appear in it. Anything shown to that customer has to be cut down to messages the platform sent under their profile, and the platform's log of message IDs tells it whose each message is.

If the customer holds the bucket, the review belongs to the customer, and the platform has no way to respond to those cases. The platform remains the customer's contact for Safety Case matters, and the EFS FAQ does not address companies that receive EFS through a platform.

Ownership also shapes failure handling. Anthropic's email about a revoked or disabled key, or a bucket that failed its daily check, is usually addressed to the platform's organization. The platform passes the news to the customer holding that key or bucket, who repairs it in their cloud account. Since the email cannot be counted on by itself, customers with their own bucket should be asked to watch that new objects keep landing in it.